Existing Claude Sonnet 4.6 chats stayed in their owners' accounts when Sonnet 4.6 left the model selector in Claude on December 8, 2026, for the Free, Pro, Max, and Ultra plans. Nothing was deleted. What changed is the model: as those chats are continued, they move to Claude Sonnet 5.5 or the user's default model, though not every chat switches automatically.